**The Secret with the key exists and my Agent Proxy pod came up. Am I done, or is there more?**

A few steps remain. With the key in place, verify the self-hosted Agent Proxy in three ways. Open the log from the pod's first start and read the license and beta notices it contains. Run the proxy's health checks. Then run the listener checks, the ones used when you start and check the Agent Proxy. After those checks, one step finishes the setup: point your runners at the proxy. By default, a runner that has the proxy's address registers through the proxy.